**policy-monitor and the four registry statuses**

`policy-monitor`, a skill in the `ai-governance-legal` plugin of anthropics/claude-for-legal, begins its direct query diff table with a row for the use case category of the proposed AI practice. For that row it consults the use case registry, which is kept in the plugin's `CLAUDE.md` configuration file. The category's status there can be one of four things: approved, conditional, never, or not present. That status is placed next to the new use case in the table so a verdict can be given.